A content operations manager for a group of consumer brands oversees thousands of pages. Each refresh needs someone to spot the weak page, choose a fix, start the job and check the result, and her small team cannot keep pace.

AirOps met the same ceiling in its own product. The workflow builder behind its early customer results relied on a human for each of those four steps: identifying the underperforming page, deciding what to do, triggering the workflow and verifying the output. That arrangement suits dozens of pages. It does not stretch to thousands of pieces of content spread over multiple brands, channels and competitive contexts that shift daily. To serve that scale, AirOps turned its product from a workflow tool into an agent runtime built on Claude and the Claude Agent SDK. The company had begun with Claude's API for content workflows and adopted the Agent SDK afterward to go further.